**An agent loop that stalls looking for sandbox output**

An agent loop refuses to continue until it finds output for each code execution call in the current Claude API response. It gets stuck on turns where Claude also called one of the application's own tools, because the API then returns the code execution call alone. The loop should run its client tools and reply first. The sandbox output arrives in a later response, following the application's `tool_result` blocks.